**Can I swap a tag on a Claude project that's already full? And could one key list all 90,000 of our product SKUs?**

Both work within the limits of the Admin API's project tags beta. The cap of 16 tags applies to what a project has after the request. A project at 16 that loses one tag and gains another in the same request still ends at 16. When you count, include tags whose tag key is archived, because they take up places among the 16.

As for the SKUs, a project tag key's list can hold up to 250,000 active values, so 90,000 fits.